# Worked example: custom spinner tips in Claude Code

While Claude works, the Claude Code spinner line rotates through short tips. The `spinnerTipsOverride` setting adds your tips to that same rotation or replaces the built-in ones. It is an object whose fields (`tips`, `tipsFile`, `label`, `excludeDefault`) are all optional, and while it is unset only built-in tips appear.

Put this in user settings, `~/.claude/settings.json`. Tip objects and `label` need v2.1.247 or later.

```json
{
  "spinnerTipsOverride": {
    "label": "Acme tip",
    "tips": [
      "Run /review before opening a PR",
      {
        "id": "gateway-errors",
        "text": "Seeing 5xx errors? Check the gateway status page first",
        "cooldownSessions": 5,
        "priority": 2
      }
    ]
  }
}
```

**The prefix.** Both tips display as `Acme tip: ...`. A `label` can be up to 40 characters and defaults to `Tip`, which the built-in tips use. It applies to tips from user, `--settings`, and managed settings; project and local tips always read `Tip`.

**The string.** It receives the default cooldown and priority, so it may return in the very next session. Its id is based on position, so reordering the list resets its show history.

**The object.** `id` and `text` are required. An id has up to 64 letters, digits, `.`, `_`, or `-`, and the first of two entries sharing one is used. History is keyed on `gateway-errors`, so it survives edits. The text is one line of at most 500 characters; ANSI escapes and control characters are stripped and whitespace collapsed.

**The timing.** `cooldownSessions` (`0` to `1000`, default `0`) keeps this tip away until five sessions later. `priority` (`-10` to `10`, default `0`) orders tips unshown for equally long, higher first, so `gateway-errors` precedes the string in a tie.